The Component View breakout rooms reference in the partner-built Zoom plugin for Claude (part of Anthropic's knowledge-work-plugins repository) opens its guidance with a step headed "First: Confirm Context". That step asks two things before any advice on breakout rooms is given. One is whether the user is the host or a participant in the meeting. The other is which view type of the Zoom Meeting SDK for web is in use: Client View (`ZoomMtg`) or Component View (`ZoomMtgEmbedded`).